**Architecture memo: reaching an inventory server inside our network**

*Context.* Our warehouse agent runs on Claude Managed Agents, which is in beta. Stock data is exposed by an MCP server, a server that offers tools to agents, and it lives on the company network. The agent's sessions run in a self-hosted sandbox.

*Decision.* We will expose stock lookups as custom tools served from the sandbox. For sessions in a self-hosted sandbox, the environment worker can serve custom tools, and these may include tools that wrap an MCP server inside your own network.

*Where the work happens.* A custom tool is analogous to a user-defined client tool in the Messages API. We specify the operations and what they return. The agent chooses when and how to call them and emits a structured request, but Claude never executes the tool. Our code does, and the result goes back to the session.

*Gating stock changes.* The tool that adjusts quantities gets this field, so that the server checks each call:

```json
{ "permission_policy": { "type": "auto" } }
```

Our side then has a duty to run only the calls that are allowed. The Go service sets this as `PermissionPolicy` (the C# spelling too), and the Java and PHP SDKs name it `permissionPolicy`.

*Wrapper output.* The inventory server returns dozens of columns per item, and the wrapper will not forward them all. It keeps only what the agent needs to determine its next step, because bloated responses waste context and make it harder to extract what matters. Items are identified by slug or UUID in place of the server's opaque row references.